**Q: We're switching our non-promptable product to a different Claude model and tweaking the prompt. Anything to redo on the guardrail side?**

Retest the limit. A non-promptable offering on Claude Platform depends on a limit that the product enforces on what end customers send or see, and testing it means actively trying to break it.

The first round belongs before launch. Run it again whenever any of these changes:

- the model
- the prompt
- a feature

Your release touches two of the three, so earlier results don't replace a new round. Have someone try to get past the limit on the updated build, and keep a record of the results, as you should for each round of testing.